Enums in the Zoom Meeting SDK can be renamed across upgrades, and one Android scenario meets this with migration-safe handling of those renamed enums. That scenario is the training/coaching session app, described in the Android Meeting SDK skill of the partner-built Zoom plugin for Claude, where it also covers breakout room and in-meeting chat flows.